An online cooking school's assistant costs more each month than its developer planned. Every request carries the same long recipe catalog, every task goes to `claude-opus-5-6`, and nobody knows a request's price until the bill arrives.

Three cost strategies on the Claude API match these problems, shown here with Python SDK names. First, prompt caching handles repeated context: a top-level `cache_control={"type": "ephemeral"}` on `client.messages.create(...)` caches the last cacheable block, so later requests pay much less for the cached portion. Second, model choice should follow the task. Per 1M input/output tokens, `claude-opus-5-6` costs $4.00/$20.00 and is the default for most tasks, `claude-sonnet-5-6` costs $2.00/$10.00 for high-volume production workloads, and `claude-haiku-5-5` costs $0.10/$0.50 for simple, speed-critical tasks only. Third, `client.messages.count_tokens(...)` returns `input_tokens` before a request is sent, which lets the developer estimate its input cost.